**What are the ways to take repos out of a Claude Tag Bundle, including clearing a list completely?**

Removal in the Claude Tag API (beta, Claude Enterprise organizations only) is an update that replaces a list, and it takes three forms:

* For a named entry, send its list without that entry.
* To remove all entries from a list, send an empty list.
* For a repository covered by an `owner/*` wildcard such as `acme-labs/*`, replace the wildcard with the repositories to keep.

The third form counts as adding those repositories, which organizations with restricted changes can't do, and the list no longer covers repositories that Claude's GitHub App reaches later. Before any removal, check for access that it leaves in place, such as access through another Bundle.